**When to add process steps**

Process steps, meaning step-by-step instructions in a prompt for Claude, are meant for complex problems. The Claude Academy course Building with the Claude API recommends adding them when dealing with:

- troubleshooting complex problems
- decision-making scenarios
- critical thinking tasks
- any situation where Claude should consider multiple angles

Guidelines about output qualities have a wider reach and go in almost every prompt.